**Decision guide: account or user scopes for Zoom Phone outbound calling**

This guide follows the granular OAuth scopes reference in the Zoom plugin for Claude (anthropics/knowledge-work-plugins). Scopes for Zoom Phone's Outbound Calling endpoints, like those for Monitoring Groups, take the form `phone:<action>:<resource>:<admin|master>`, where the action is read, write, update or delete.

**Is the app only viewing settings?** Choose a read scope. At each level, a single read scope is listed for getting the outbound calling countries and regions and for listing exception rules. For the account, it is `phone:read:list_outbound_calling_rules`. For a user, it is `phone:read:user_outbound_calling_rule`.

**Is the app changing something that already exists?** Choose an update scope, which is listed both for updating the countries or regions and for updating an exception rule. The account version is `phone:update:outbound_calling_rule`, and the user version is `phone:update:user_outbound_calling_rule`.

**Is the app adding an exception rule?** That is the job of the write scope: `phone:write:outbound_calling_rule` at account level and `phone:write:user_outbound_calling_rule` at user level.

**Is the app removing an exception rule?** The delete scope applies: `phone:delete:outbound_calling_rule` for the account and `phone:delete:user_outbound_calling_rule` for a user.

**Which ending does the scope take?** The names above are incomplete until a suffix is attached. Every Outbound Calling and Monitoring Groups endpoint is listed with an `:admin` scope and a `:master` scope, and no endpoint in those groups is listed with a suffix-free scope. This holds for the user level too, so listing a user's exception rules appears as `phone:read:user_outbound_calling_rule:admin` or `phone:read:user_outbound_calling_rule:master`.